`anthropic_api_key` and `claude_code_oauth_token` are the static credential inputs of the Claude Code Base Action, the GitHub Action that runs Claude Code in workflows. Neither should be set in a step that uses Workload Identity Federation, the method that exchanges the workflow's GitHub OIDC token for a short-lived access token. The README warns that "a static credential takes precedence and federation will not be used", so the federation inputs have no effect when either one is present.